**Does trying `thread` on the Claude API have side effects on ZDR features?**
*I want to benchmark time to first token on a long agent loop with threads on. Before I do, is opting in a one-way switch for how other features are treated?*

No. Sending `/v1/messages` requests with `thread` does not affect your use of other features that are eligible for zero data retention (ZDR). The exception is the feature you are testing: message threads, the beta option that holds a conversation on the server so you upload only new messages, are not ZDR eligible themselves. During your benchmark, each thread's conversation, system prompt, and tools stay encrypted in memory until they are deleted, no more than 1 hour after last use. The threaded requests need the beta header `message-threads-2026-08-12`.